**Q: PR loaded in Claude Code with `/pr`. Now what can I ask for?**

There are four kinds of output you can request once `/pr [URL]` has loaded the pull request:

- a focused review
- draft review comments
- a check of one specific concern
- a summary of the pull request

A check of a specific concern looks like this:

```
> /pr https://github.com/example/api/pull/4471
> is the error handling solid?
```

Before answering, Claude Code fetches the diff, review comments and CI status, and reads the changed files in their repository context. All of this depends on the GitHub CLI being authenticated, which takes one run of `gh auth login`.